Letting a support agent see, as it happens, what a customer is doing in the browser is called real-time co-browsing. Zoom offers this without plugins or browser extensions, because its implementation is written purely in JavaScript. The library that does it is the Zoom Cobrowse SDK, as documented by the zoom-cobrowse-sdk reference skill in the partner-built Zoom plugin for Claude.